# Time-to-Live Caching in MCP: An Overview of SEP-2549

A Model Context Protocol (MCP) client finds out what a server offers by calling methods on it, and each call returns the current set of features. SEP-2549, titled "TTL for List Results", lets the server also say how long that answer stays good. Caitie McCaffrey created this Standards Track proposal on 2026-04-09, and it reached Final status.

TTL stands for time-to-live. In SEP-2549 it is the period during which a client may regard a response as fresh before fetching it again. A client that knows this period can cache feature lists and lean less on notifications pushed by the server. The change is fully backward compatible.

Two fields carry the caching information: `ttlMs` holds the TTL, and `cacheScope` controls who may cache the response. They are added to the result objects of five methods:

- `tools/list`
- `prompts/list`
- `resources/list`
- `resources/read`
- `resources/templates/list`

The idea is borrowed from the web. HTTP caching with `Cache-Control: max-age` and the TTLs used in DNS have long shown that a time-based freshness hint is a simple, well-understood way to cut unnecessary refetches.

Notifications remain part of the protocol. The TTL is a supplement to server push and not a replacement for it, so the two mechanisms can coexist.

Because SEP-2549 is Final, it is kept as a historical record of the design as it was accepted. Protocol changes made after finalization do not appear in it. For authoritative requirements, implementers use the current MCP specification and its changelog.